**Matching a Google Vertex location to a TypeScript SDK release**

A TypeScript app that targets the EU region on Google Vertex relies on support that arrived on 2026-04-10 in version 0.16.0. The US multi-region endpoint became supported on 2026-04-03 with version 0.15.0. The global endpoint came earliest of the three, on 2025-08-05 in version 0.13.0. All of these version numbers belong to the Anthropic TypeScript Vertex SDK.